**An MCP connection failed in one of my sessions on self-hosted Claude Managed Agents, and the tools from that MCP server are missing. I've been waiting for it to reconnect. How long should that take?**

It might never reconnect in that session. A self-hosted Claude Managed Agents server doesn't retry some failed MCP connections, so waiting may not restore the tools.

To get the missing MCP tools back, you might need to start a new session. If your application came from hosted Claude Managed Agents and assumes a failed MCP connection always recovers by itself, revise that logic so it can create a fresh session when an agent's MCP tools stay unavailable.